A persistent store is part of the production setup recommended by the Team Chat / Chatbot deployment guide in the partner-built Zoom plugin, which belongs to Anthropic's knowledge-work-plugins repository. The guide lists three things to keep in it: OAuth tokens for the Team Chat API, installation state for the Chatbot API, and idempotency keys for webhooks. An idempotency key identifies a webhook that has already been handled, and the guide's stated reason for storing these keys is to avoid double-processing.